Claude for Financial Services, Anthropic's package for financial firms, handles portfolio reporting for asset management teams. Working from a team's holdings data, it generates IC (investment committee) memos, performance decks, portfolio reviews, and portfolio attribution. Anthropic says that Claude synthesizes positions and attribution while the team shapes the investment thesis.